A quick message router and a detailed document reviewer may place very different demands on the Claude API: one could care most about a short wait, the other about the quality of what comes back. Because Anthropic's Claude models vary in capability and performance, each application can weigh its own speed and quality requirements and pick the closest match. That step, model choice, is one of the most direct ways to lower latency.